`ccr.session.id` is the OpenTelemetry attribute that identifies a Claude Code cloud session, and its value equals the session's `CLAUDE_CODE_REMOTE_SESSION_ID`. Group or filter on it to tell cloud sessions apart. The similarly named `session.id` isn't the right key for that job: it is Claude Code's own session ID, which `/clear` replaces. Both attributes appear by default, under the control of `OTEL_METRICS_INCLUDE_SESSION_ID`.